A designer has an idea for a feature but no engineer free to build a test version, so it may wait weeks. She is curious whether staff elsewhere get from idea to something usable the same day.

At Spotify they can, according to its episode of Office Hours with Boris Cherny, a series on claude.com. Employees there can describe an idea and have Claude build a working prototype in an hour or two. The guest, Niklas Gustavsson, is Spotify's Chief Architect and VP of Engineering. Of his own work he said: "I found myself not using an IDE anymore. The way that I was working had completely changed. A change that I had not seen in the 30 years that I’ve been doing this type of work." An IDE, or integrated development environment, is an application for writing code.